**Q: Just checking before I run anything: the tests folder in pr-review-crew doesn't call a model, right? And where are the prompts and benchmark numbers?**

Right. In the pr-review-crew quickstart of anthropics/claude-quickstarts, `tests/` contains offline tests with no model call. Each agent's prompt is in `prompts/`. The measured tables come from `tables.py` and `results/`, and one command prints them:

```bash
python tables.py
```

One more folder worth knowing is `ci/`, which holds the workflow and the code it runs on GitHub. When you copy the quickstart into `tools/pr-crew/` for CI use, the README has you leave out `tests/`, along with the demo shop `tinyshop/`.